Someone on a Claude Max, Ultra or Team plan who wants to call the Claude API already has credits for it in the plan. Linking a Claude Console organization to the plan is the step that claims them. Three kinds of usage are excluded: Claude Code, the Claude apps (extra usage among them), and Claude usage in third-party apps billed through linked billing. This plan benefit is called monthly API credits.